**Q: Disk filled up mid-run, and I saw `[journal] write failed`. Did I just pay for a Claude subagent's work and lose it?**

Not for the current run. The Python orchestration mode example for the Claude API saves subagent results to a JSON journal, and a failed save is not allowed to discard the result. The helper catches `OSError`, reports it on stderr, and hands the result back anyway:

```python
except OSError as error:
    print(f"[journal] write failed: {error}", file=sys.stderr)
return result
```

Since that entry wasn't saved, a later rerun computes the subtask again. Reading is just as tolerant, treating an unreadable or malformed file as empty:

```python
def _load_journal() -> dict:
    try:
        with open(JOURNAL_PATH) as file:
            return json.load(file) or {}
    except (OSError, json.JSONDecodeError):
        return {}
```